**Q: Which kinds of MongoDB search does the Claude Managed Agents fraud example cover? I only want the retrieval code, not the fraud logic.**

Four patterns: vector search, full-text search, reciprocal rank fusion, and `$graphLookup`. They appear in the Claude Cookbook recipe "Fraud Review Agent with MongoDB Atlas and Claude Managed Agents," published in June 2026 by Mohammad Daoud Farooqi.

The recipe presents these four as liftable building blocks, so you can take them out of the fraud-review example and reuse them in your own Claude Managed Agent. In the recipe, MongoDB Atlas serves as the agent's retrieval engine and graph store as well as its system of record. The Cookbook tags it under RAG & Retrieval, Integrations, Tools, and Claude Managed Agents.